**Need a quick smoke test that streaming works with `claude-opus-5-6`. Python SDK. Snippet?**

This basic request sends one message and prints the text as it arrives:

```python
import anthropic

client = anthropic.Anthropic()

with client.messages.stream(
    model="claude-opus-5-6",
    messages=[{"role": "user", "content": "Hello"}],
    max_tokens=256,
) as stream:
    for text in stream.text_stream:
        print(text, end="", flush=True)
```

The `client.messages.stream(...)` call goes in a `with` statement, which gives you the `stream` object. The loop over `stream.text_stream` sits inside that block and yields pieces of text, so you don't parse server-sent events yourself. Passing `end=""` joins the pieces without added newlines, and `flush=True` shows each one immediately. If the API sends an error mid-stream, the SDK ends the stream and this loop gets an error.